**Managed service (Cyber Verification Program)**

A managed service is one type of external use in Anthropic's Cyber Verification Program (CVP). The organization's staff use Claude to do security work for a customer. That customer receives only finished deliverables reviewed by the staff, and never prompts the model or sees its raw output. Anthropic is accepting managed service applications from organizations already approved for a CVP tier. The applicant should be ready to explain how the service runs, who operates the model, and what customers receive, and to supply a security contact plus the name and title of the company officer who signs off.